**A small Go helper for first-line triage**

On-call engineers supporting Claude Managed Agents (beta) can route errors from a `limited` cloud sandbox, where network access is restricted, using only the status and message text of a failed Claude API call.

```go
func nextStep(status int, msg string, isFileCall bool) string {
	prefix := "Requests sent from a sandbox with restricted network access are not allowed to "
	switch {
	case status == 400 && strings.Contains(msg, "cannot be redeemed from a sandbox with restricted network access; retry without it"):
		return "move call, or retry without the fallback credit"
	case status == 400 && strings.HasPrefix(msg, prefix+"validate a credential."):
		return "move mcp_oauth validation out of the sandbox"
	case status == 400 && strings.HasPrefix(msg, prefix+"use this endpoint."):
		return "move call out of the sandbox"
	case status == 403 && msg == "Access restricted by network policy. Contact IT Administrator.":
		return "move call out of the sandbox"
	case status == 404 && isFileCall:
		return "check which organization owns the key"
	}
	return "inspect by hand"
}
```

The first three branches are the complete set of 400 restrictions: fallback credit redemption in the Messages API, validation of an `mcp_oauth` vault credential, and the other calls listed with 400.

The fourth branch catches the 403 used for restricted calls that have no vault or memory message of their own. The Claude API sends it, so extending the host list won't clear it.

The 404 branch depends on the call type because file upload and download errors give no reason and resemble a missing file. If another organization owns the key, the call moves out.

Vault and memory 403s fall through to manual review, as does a 403 that names a blocked host. That last case is a different error, and for it the environment's host list deserves a look: `AllowedHosts` in Go and C#, `allowedHosts` in Java and PHP, `allowed_hosts` otherwise.